**Q: I allowed `github.com:443` in my Claude Code sandbox settings, but `git push` over SSH still fails. Isn't the host already allowed?**

It's allowed only for port 443. Claude Code's Bash sandbox limits which hosts Claude's shell commands can reach, and an entry such as `github.com:443` in `sandbox.network.allowedDomains` excludes port 22, which Git over SSH needs. List the host with no port:

```json
["github.com"]
```

If you connect through a corporate proxy, confirm that it permits port 22 as well.

Bitbucket Cloud users have one more check. An entry for `bitbucket.org` doesn't cover `ssh.bitbucket.org`, so if your remote uses `ssh.bitbucket.org`, add that host to the list too. After the host and proxy are sorted out, check that the sandbox can read your SSH key file.